Anyone following the "Connect a gateway" page in the Federated cloud access part of the Claude Tag documentation can read working code side by side with it. That code comes with conditions, since nobody maintains it, contributions are not accepted, and it is not a supported product. Before using it in production, a team is expected to read it, adapt it and review it against its own security requirements. The repository holding this reference implementation is `anthropics/claude-tag-wif-gateway-sample` on GitHub, titled "Claude Tag Custom Gateway — Sample Implementation".